"Who measured this?" A skeptical engineering manager at an auction-house cataloguing company has written that beside every expected saving in a Claude API cost proposal.

The measured results behind the cost-optimization workflow trace to two things Anthropic has published. One is the platform guide "Optimizing for cost and intelligence". The other is the cookbook "Cost optimization on the Claude API", a runnable worked example of the whole workflow from end to end:

```
https://platform.claude.com/cookbook/cost-optimization-cost-optimization
```

The proposal's author can cite both, and the manager can run the cookbook herself. Two cautions belong with the citation. The published results show direction and rough size and are not guarantees, so only validation on the cataloguing workload makes a number true for this project. Also, where a freshly fetched page shows a different measured figure from one quoted elsewhere, the page wins.